**Four things a developer can do with tunnel certificates**

Making a new certificate for a tunnel, fetching one by its ID, listing those that belong to a tunnel, and archiving one are the four actions Anthropic offers for tunnel certificates. In the API reference their names are Create Tunnel Certificate, Get Tunnel Certificate, List Tunnel Certificates and Archive Tunnel Certificate. Together they make up the Certificates resource of the Tunnels API, a research preview that can change with no deprecation period. All four need this header:

```http
anthropic-beta: mcp-tunnels-2026-06-22
```